**`sync_destinations` on `org_directory_resync_started`**

`sync_destinations` is an optional array of strings on the `org_directory_resync_started` activity in the Compliance API feed (`GET /v1/compliance/activities`). It lists the sync destinations that an organization directory resync targets, for example accounts and rbac. The `org_directory_resync_completed` and `org_directory_resync_failed` activities do not define this field.

```json
{
  "type": "org_directory_resync_started",
  "sync_destinations": ["accounts", "rbac"]
}
```

Other fields, including `actor` and `resync_uuid`, are left out of this example.